Refused role attempts and a short-lived object under `verify/` or `safeguards-data/verify/` are expected activity in an Enterprise Frontier Safeguards (EFS) bucket on Amazon S3. Checks of the setup include tries that should be denied, read how the bucket is configured, and write, read, then delete one small test object. An object that appears and vanishes under `transcripts/test-setup/` comes from the transcripts check. This activity comes from later checks and from the Claude Console's "Test setup" button, pressed after the Terraform apply completes.